**Building an "orchestrate freely" switch into an agent app**

Say a research app has a switch that, while on, allows its agent to start multiagent workflows automatically. That permission is costly, so it should begin and end clearly. The pattern has three parts: an opening grant of standing consent when the switch flips on, a short reminder repeated every several turns, and a notice when the user turns the mode off. On supported models like Claude Opus 5.6, the Claude Messages API delivers that grant as a mid-conversation system message.